**I enabled dynamic workflows on my Claude Managed Agents agent. Which endpoint do I call to kick off a run?**

There isn't one. In Claude Managed Agents (beta), a workflow is a program that the agent writes to run many agents and combine their results, and a workflow run is its background execution on the server. Enabling `workflows` in the agent's `multiagent` block makes runs possible, but the decision about when to start one belongs to the agent.

You steer that decision in two places. The agent's system prompt can carry a standing instruction about when a run is appropriate. Alternatively, create a session as you would for any agent, describe the job in a `user.message`, and ask for a run right there. Dynamic workflows need the `multiagent_20261001` type, which Amazon Bedrock doesn't offer.